Token bills pushed the developer of a car-repair diagnostics agent on Claude Mythos 5.2 to snip old messages and prune past sensor readouts returned by tools. When a request fails, a handler also strips content and retries without recording what it removed.

These are tier 4 causes, labeled "stop", under preserved thinking on the Claude API, where each `thinking` block must match the conversation sent before it. The tier covers prefix surgery to save cost (snipping, pruning old tool results, removing content after a cache breakpoint), a missing predecessor, and an unrecorded strip-and-retry.

No workaround exists for any of them, so the developer has to stop doing them. The API's own server-side threshold compaction and context editing do not count as edits. One exception applies to the rule: a secret, personal data or injected text should still be removed.